**Q: So I've got a couple of cleanup hooks on `SessionEnd` in Claude Code, and they seem to run out of time almost instantly. Is that expected?**

Yes. `SessionEnd` hooks of any type share a budget of 1.5 seconds. It is one shared allowance for all of them, which is far shorter than the 10-minute default that command hooks have on most events.

To get more time, set a longer per-hook `timeout`, in seconds, in your settings. Claude Code raises the shared budget to match, up to 60 seconds. Setting `"timeout": 30` on a hook in your settings, for example, raises the budget to 30 seconds.